In a Claude Managed Agents agent definition (beta `managed-agents-2026-04-01`), `system` describes the agent's role and how it should behave. The field sits at the top level of the JSON sent to `POST https://api.anthropic.com/v1/agents`, beside `name`, `model` and `tools`. A session can replace it for that session only with the `agent_with_overrides` form of `agent`. An agent named "Code Reviewer" on `claude-opus-5-6` sets it like this:

```json
"name": "Code Reviewer",
"model": "claude-opus-5-6",
"system": "You are a senior code reviewer. Be thorough and constructive."
```